"Where is this actually written down?" asks a contractor who has inherited a farm-equipment dealer's parts-lookup assistant. The code calls Claude Haiku 4.5 through Amazon Bedrock's InvokeModel API, and his only guidance is a handful of comments left by the previous developer.

InvokeModel is one of two APIs on Bedrock's `bedrock-runtime` endpoint, the other being Converse. Claude Platform covers that integration, including its Bedrock-style model IDs, at this address:

https://platform.claude.com/docs/en/build-with-claude/claude-on-amazon-bedrock-legacy

The URL ends in `claude-on-amazon-bedrock-legacy` and does not contain the words `bedrock-runtime`, so it is easy to pass over when scanning links. While reading, the contractor can confirm that the assistant sends the ID that Claude Haiku 4.5 has on this endpoint, `global.anthropic.claude-haiku-4-5-20251001-v1:0`.